**Wiring up yes and no buttons for integration requests**

At a marketing firm, Beatriz is adding two buttons to the admin team's internal review page so that a reviewer can accept or turn down a requested integration. She assumed that she would have to update a status field on the request.

The Anthropic TypeScript SDK gives each decision on a connector request its own beta method. `client.beta.organization.connectorRequests.approve` sends POST /v1/organizations/connector_requests/{directory_connector_id}/approve, and `connectorRequests.deny` sends POST /v1/organizations/connector_requests/{directory_connector_id}/deny. The first argument of both is the directory connector ID, which identifies the request.

```ts
const result = accepted
  ? await client.beta.organization.connectorRequests.approve(directoryConnectorID, { ...params })
  : await client.beta.organization.connectorRequests.deny(directoryConnectorID, { ...params });
```

Either branch yields a `BetaConnectorRequest`, so `result` has one type. In this code, `accepted` is Beatriz's own flag for the button that was pressed, `client` is the SDK client, and `params` is the request's parameters.